Poking around a Kubernetes node, an operator for a city parking app finds the dispute-reply service's identity token stored on the node's disk. Two containers were passing it through a disk-backed folder.

That token is a JWT-SVID, the signed identity SPIRE issues and the service presents to Anthropic's token-exchange endpoint under Workload Identity Federation for the Claude API. It is a bearer credential, so the volume that the spiffe-helper sidecar shares with the application container should be memory-backed: an `emptyDir` with `medium: Memory`. The token then never reaches the node's disk.

The pod needs these mounts and one variable:

- The SPIRE Agent socket, mounted from the host into the spiffe-helper sidecar.
- The `emptyDir` volume, mounted at `/var/run/secrets/anthropic.com` in both containers.
- `ANTHROPIC_IDENTITY_TOKEN_FILE=/var/run/secrets/anthropic.com/token`, set on the application container.